# Design note: the confirmation points between first sign-in and imported work

Someone who starts on Claude Desktop connected to Claude for Government and imports data from Claude for Government Web (the web app) confirms something at five points.

**Signing in to Claude Desktop.** The agency sets up the app, and your work account is enough, with no separate Claude account. After **Sign in with your organization**, you enter your work email in the browser, sign in as usual at your agency, and acknowledge the system-use notification. The pairing code is compared: check that the browser's code matches the one in Claude, then select **Approve**.

**Authorizing the import.** This code is typed. After **Sign in to Claude for Government Web…** and **Sign in**, Claude Desktop shows a one-time code, valid for a few minutes, and opens a tab in your default browser. Enter the code there and approve the request, signing in with your work account if asked.

**Checking identity and contents.** Confirm that the displayed email is your work address before clicking **Fetch export**. When the download ends, **Continue** shows what will be added, and **Import** begins a process that can take a few minutes.

**Resuming a conversation.** The first message you send in each imported conversation triggers a prompt, answered with **Trust and resume**.

**Accepting project instructions.** An imported project that had instructions carries a notice, and Claude holds off following them until you choose **Review instructions** (edit and save) or **Use as is**. Versions earlier than 1.25927.0 follow them straight away.